Copying a long-lived secret into every environment is the part that bothers an engineer at a weather analytics firm. His company already has an identity provider, and he wants the stack connecting Claude to internal forecast tools to obtain credentials by itself.

For MCP tunnels on Claude Platform (research preview, Claude API), which reach private Model Context Protocol servers, the recommended way to authenticate to the Tunnels API is programmatic access. He sets up Workload Identity Federation when creating the tunnel. The stack then mints short-lived API tokens from the identity provider, fetches the tunnel token, and generates and registers a CA certificate automatically.

Three things are required: permission to manage federation rules, a registered OIDC issuer, and a federation rule with this scope:

```
workspace:manage_tunnels
```

The alternative is manual authentication with static credentials.